Changing a seat tier's **Allowed models** in Claude for Government takes effect at two different times. Access changes straight away. The model picker in a member's Claude Desktop, which lists the models they can choose, shows the change only the next time they start the app. After removing a model, administrators should therefore have members fully quit and reopen Claude Desktop.